**Q: How can I find out how much disk space my Claude Code plugins' saved data takes up?**

Use `--data-size` together with `--json`, since it has no effect alone. With no argument it measures every installed plugin's saved data directory. Give it a `name@marketplace` to measure only one:

```bash
claude plugin list --json --data-size
claude plugin list --json --data-size formatter@my-marketplace
```

The result is in `dataDirSize`, an object with `bytes` and `human`, which is absent when the directory is missing or empty. When the directory exists but couldn't be measured, you get `dataDirUnreadable` set to `true`. Both fields are for marketplace installs only.

If the name you pass has no install record, no list is printed. The command prints `--data-size names a plugin that is not installed` and exits `1`.